**Files API steps?**

What's the sequence for using the Anthropic Files API with an image? Short version, please.

It takes three steps:

1. Upload the file with a separate API call. It can be an image, a PDF, a text file or another kind of file.
2. Read the file metadata object that comes back. It contains a unique file ID.
3. In future messages, reference that file ID instead of including the raw file data.

For an image, the file ID goes inside an image block. You can send that block with text such as "What do you see in this image?" and Claude answers about the uploaded picture, just as it would if the raw image data had been in the message.